Secure access from Claude to data and functionality held in Filevine is what one Claude marketplace plugin offers, according to its listing. The connection runs through the Filevine API, so Claude can both reach that data and work with it. The plugin is named Filevine, and its marketplace address is claude.com/marketplace/plugins/filevine-api.